**Are OpenTelemetry spans always ZDR eligible, even when the traced call uses something like code execution?**

Not always. OpenTelemetry export on the Claude API is eligible for zero data retention (ZDR), but each span has the same ZDR eligibility as the feature that produced it. Code execution isn't ZDR eligible, so neither are its spans. The export is not HIPAA eligible, although HIPAA organizations can export metadata.

Spans from the SDK travel directly from your environment to your exporter. After delivery, the data is held outside Anthropic by the service that you chose, and that service's retention and access controls apply to it.